A helpdesk tool in C# drafts replies to support tickets. Its developer wants to see the HTTP headers that come back with each answer and has started writing a separate hand-rolled HTTP call, because the normal SDK call hands back only the parsed message.

The Claude C# SDK covers this with `WithRawResponse`. Placed right after the client, it makes the call return the HTTP response, whose headers can be read. Calling `Deserialize()` on that response then produces the usual `Message`, so a single request supplies both.

```csharp
using var response = await client.WithRawResponse.Messages.Create(new MessageCreateParams
{
    Model = "claude-opus-5-6",
    MaxTokens = 1024,
    Messages = [new UserMessageParam { Content = "Hello" }],
});

Message message = await response.Deserialize();
Console.WriteLine(message.ID);
```

Here `client` is an `AnthropicClient`. The order matters: it is `client.WithRawResponse.Messages.Create`, and `Deserialize()` is awaited.